Keeping a Slack workspace's existing Claude Tag settings while bringing it under Terraform starts with finding out what they are. Importing the workspace and then running a plan shows the stored values. Each one that should survive is then written into `settings`, since the first apply clears stored values that `settings` omits. This import, plan and copy sequence is the documented preparation for the Anthropic Terraform provider's `anthropic_beta_claude_tag_slack_workspace` resource.